**I've always believed that forcing a tool call is what makes the arguments valid. Is that right?**

Those are separate guarantees in the Claude Messages API. Forcing, through a `tool_choice` of `any` or `tool`, makes a call happen. The feature for inputs that match your `input_schema` is strict tool use, which you turn on with `strict: true` on the tool definition. If valid arguments are your goal, leave `tool_choice` at `auto` and use strict tool use. That is the route on models that return a 400 error for forcing, such as Claude Mythos 5.2 or Claude Sonnet 5.5. Under `auto`, Claude can still reply with no call. On a model that accepts forcing, like Claude Opus 5, `any` combined with strict tool use guarantees the call as well as the schema match.